**Q: First day with pdfjs-dist. How do I open a PDF, find out how long it is and grab page one?**

Call `pdfjsLib.getDocument()` with the file. It returns a loading task, and awaiting that task's `.promise` gives you the document. Anthropic's PDF skill reference in the anthropics/skills repository shows the sequence inside an async function:

```javascript
import * as pdfjsLib from 'pdfjs-dist';

const loadingTask = pdfjsLib.getDocument('document.pdf');
const pdf = await loadingTask.promise;

console.log(`Loaded PDF with ${pdf.numPages} pages`);

const page = await pdf.getPage(1);
```

`pdf.numPages` holds the page count. Page numbers in pdfjs-dist start at 1, so `getPage(1)` returns the first page, and that call is awaited too. pdfjs-dist is the package of PDF.js, Mozilla's browser PDF library.